**Unknown values of `error.details.unsupported`**

`error.details.unsupported` can appear on the 400 `thread_unsupported_request` and names a feature that message threads can't take. Message threads are the Claude Messages API beta (header `message-threads-2026-08-12`) that holds a conversation on the server. For a value your code knows, removing the named feature is an option. For a value your code doesn't recognize, the rule is fixed: treat it as "send without `thread`" and issue the request with that field left out.